**Q: The Claude Code desktop app shows a mode called "Manual", but a teammate insists there's no such mode and I must mean "default". Who's right?**

You're both describing the same thing. The permission mode's name is `default`, and Manual is the label it carries in the Claude Code CLI, the VS Code extension, the JetBrains extension, and the desktop app. Claude Code also accepts `manual` as an alias for `default`, so either word refers to that one mode.

As for behavior, `default` prompts you before most edits, shell commands, and network requests. The word "most" matters, because some actions need no approval even in Manual mode. File reads within your working directory are one example, and a built-in set of read-only Bash commands is another.